Back from three weeks of leave, site reliability engineer Anton finds that each Claude Code prompt fails with no retry attempts. He suspects the office network until he reads the line, which is one of these:

```text
Anthropic profile login expired · Re-authenticate your Anthropic profile
Login expired · Run /login to sign in again, or re-authenticate your Anthropic profile
```

Claude Code is authenticating through an Anthropic credential profile, which holds a saved login credential. That credential has expired, and the profile has no refresh credential Claude Code can use to renew it. In this state Claude Code stops each request locally without retrying.

Anton runs `/status` to confirm the active credential source and profile name. If his message leads with `Login expired`, running `/login` signs him in again. Otherwise he renews the profile's credential.